Reviewing moderation queues, browsing leaderboards and auditing community structure do not have to wait on a custom export, according to one listing in the Claude marketplace on claude.com. The claim is made for a plugin that connects a Gainsight Customer Community to Claude. It is the Gainsight Community MCP, published under the title Gainsight (Customer Communities).